**What the reply to a pending programmatic tool call may contain**

Adding a text block beside the tool's output breaks a rule of programmatic tool calling on the Claude API. Once a response returns a pending call to a tool that sets `AllowedCallers` (a field on `ToolParam` in the Anthropic Go SDK), the following request's user message is limited to a single kind of content. Every block in that message has to be a `tool_result`.